**Is it true that a scheduled task can now sit waiting for me because of how "Always allow" works in Claude Code's Desktop and IDE prompts?**

Yes, that can happen. Claude Code 2.1.325 changed the "Always allow" choice in Desktop, IDE and SDK hosts. A rule on its own is now offered only in cases where saving it would actually allow that same command again. The changelog spells out the consequence: a scheduled task that depended on such a rule can now stop and wait for you. If a task that used to finish unattended is stuck at a prompt after updating, this change is worth checking.